Guessing module paths has cost Jun an evening. He is writing a Rust server that offers tools to Claude, and he keeps trying different `use` lines to find where each type and macro lives.

The weather server in the Model Context Protocol (MCP) tutorial gives him a pattern to copy. It uses `rmcp` 3.4, the MCP SDK for Rust, with the `server`, `macros` and `transport-io` features, and places this block near the top of `src/main.rs`:

```rust
use rmcp::{
    ErrorData, ServerHandler, ServiceExt,
    handler::server::{router::tool::ToolRouter, tool::schema_for_output, wrapper::Parameters},
    model::*,
    schemars::{self, JsonSchema},
    tool, tool_handler, tool_router,
    transport::stdio,
};
```

`ErrorData`, `ServerHandler`, `ServiceExt`, `tool`, `tool_handler` and `tool_router` come from the crate root. `ToolRouter`, `schema_for_output` and `Parameters` sit under `handler::server`. `Parameters` unwraps the arguments a client sends to a tool, `schema_for_output` builds the JSON Schema a tool advertises for its results, and `stdio` is the standard input and output transport.